The README template for token requirements, in the plugin-dev toolkit's mcp-integration authentication reference, has three parts. "Required Environment Variables" shows exports such as `API_TOKEN` and `API_SECRET`. "Obtaining Tokens" gives numbered steps for creating and copying a token. "Token Permissions" lists the access that the token needs. The reference says authors of Claude Code plugins should always document these requirements in the README.